**Keeping chunking logic after a move to Google Cloud**

A screenwriting app splits long scripts into pieces sized to what the model can take in one request. Its developer tuned those sizes on the Claude API. Now that the company is switching to Claude Models on Google Cloud (Anthropic managed), the developer has started writing a second set of smaller sizes "just in case."

That second set isn't needed. Claude Models on Google Cloud (Anthropic managed) is the Claude API, run by Anthropic and reached through a Google Cloud project, and its context window sizes are the same as on the Claude API. The context window limit is set per model, so the figure to check is the one for the model the app calls. If the app keeps the same model, its existing sizes carry over.